A developer at a customer-support chatbot company uploads a rough draft finding first, plans to polish it later, and expects an error message if anything is malformed.

Neither assumption is safe in Enterprise Frontier Safeguards (beta) on Claude Platform. The upload is a response file, the team's answer to a Safety Case in which Anthropic asks it to investigate messages. Anthropic doesn't report an invalid file. The team has to check it against the validity rules itself, covering path, required fields, categories, size, and encoding.

Drafts carry a different risk. Anthropic counts the first valid response that it reads, and the response can't be changed afterward. A well-formed draft could become the final answer. Until Anthropic has read a valid response, the file can be replaced, so an invalid upload is fixable. The better workflow keeps drafts outside `review-responses/` and validates before uploading.